**Q: What did winners of the Claude 4 Invite Sweepstakes get? Could they swap it for something else or give it to a friend?**

Each winner of Anthropic's 2025 Claude 4 Invite Sweepstakes received a four-month subscription to the Claude Max 5x Plan, with an approximate value of $400. Swapping and gifting were both ruled out, because the Official Rules permitted no substitution or transfer of the prize by the winner. There was also a limit of one prize per person. That limit held even though a user could earn as many as 100 entries and the random drawings were scheduled across 10 days.